A birdwatching app's developer has two jobs in mind: a permanent watcher that checks Claude usage every five seconds, and a one-off download of many result pages back to back. Only the second fits as planned.

The legacy Usage and Cost API (`/v1/organizations/usage_report/messages` and `/v1/organizations/cost_report`, for Claude Console organizations) supports polling once per minute for sustained use. The watcher should slow to that rate. Short bursts at a higher frequency are acceptable, and downloading paginated data is exactly such a burst, so the one-off job can fetch its pages without minute-long pauses.

If a dashboard needs to redraw every few seconds, it should read from cached results that one process refreshes. Faster polling would gain little anyway, since usage typically appears within about 30 minutes after a request completes. New integrations are pointed to the Usage and Cost Analytics API, in beta.